New stores opened too close to existing ones, and drawing sales away from them, was an explanation for slowed growth that no one at a hypothetical retail company had put forward. The pattern was a little unclear with stores listed by city and became clear when they were filtered by proximity to a new store. A regression of sales impact against that distance supported it. Leadership's four theories found no support in the data, although one could not be fully excluded. These findings came from Claude Opus 5.5 in an Anthropic demo.